A successful pause request doesn't mean that the pause is complete yet. A self-hosted Claude Managed Agents server answers with the agent object, and its state can still read `pausing`. The value to wait for is `paused`, which typically arrives within 30 seconds in `status.type`. A shortened response looks like this:

```json
{
  "id": "agent_local_011CYm1BLqPXpQRk5khsSXrs",
  "type": "agent",
  "status": {
    "type": "pausing",
    "paused_reason": {
      "type": "manual",
      "paused_by": { "type": "api_actor", "api_key_id": "server" },
      "paused_at": "2026-11-30T19:47:31.371070Z"
    }
  }
}
```